monday offers agents in two forms, ready-made and custom, and either kind joins a customer's team. Once there, an agent is assigned work and reviewed like any teammate. monday's Claude Marketplace listing presents this under the heading "Run an unlimited workforce for any job" and says the agents start working right away.